**Q: We have old Zoom Phone code still running and new features starting next sprint. How should we handle the mix of old and new field names?**

The Zoom plugin for Claude, which is partner-built and lives in the anthropics/knowledge-work-plugins repository, gives two recommendations for this in the compatibility strategy of its Zoom Phone migration notes. The first is to add adapters for old and new field names during transition windows, so that code can handle both sets of names. The second concerns new work: prefer v3 naming for all new features and schemas. The same strategy also recommends standardizing storage on the fields `call_id`, `call_history_uuid` and `call_element_id`.